**Q: I'm new to the Claude Agent SDK in TypeScript. I found the example session store adapters on GitHub. How do I actually hook one up?**

Copy the directory for the backend you want (S3, Redis or Postgres) into your project. The adapter itself is `src/{Backend}SessionStore.ts`. Install that backend's client library, then pass the store to `query()` through `options.sessionStore`. For Redis it looks like this:

```typescript
import Redis from 'ioredis'
import { query } from '@anthropic-ai/claude-agent-sdk'
import { RedisSessionStore } from './RedisSessionStore.js'

const store = new RedisSessionStore({
  client: new Redis({ host: 'localhost', port: 6379 }),
  prefix: 'transcripts',
})

for await (const message of query({
  prompt: 'Hello!',
  options: { sessionStore: store },
})) {
  if (message.type === 'result' && message.subtype === 'success') {
    console.log(message.result)
  }
}
```

You copy instead of importing because the adapters live under `examples/`, which keeps heavyweight optional dependencies out of the SDK package. They are reference code and are not maintained for production.